**A restricted agent that never asks questions (Claude Agent SDK)**

If an agent built on the Claude Agent SDK lost the ability to ask clarifying questions after its capabilities were narrowed, look at the `tools` array in the query options. A list holding only `Read`, `Glob` and `Grep` makes a read-only agent, and it also leaves out the tool that Claude uses for questions. With no `tools` array that tool is present by default; with one, it has to be named. The entry to add is `AskUserQuestion`, shown here in Python:

```python
tools=["Read", "Glob", "Grep", "AskUserQuestion"]
```